**Taking running sessions out of Auto mode without a restart**

Cowork tasks and Code sessions already running in Auto mode can be moved out of it while Claude Desktop stays open, WSL sessions excepted, and they announce the switch. This became true for third-party (3P) deployments on 2026-11-10 with v5.1231.0. It happens at the next configuration check (by default, one every 10 minutes) after device management sets `autoModeEnabled` to `false`.